**Textbook passage: what the Field monitor frontmatter gives the agent (Claude Managed Agents)**

An `agent.md` file opens with YAML frontmatter that configures the agent, followed by a Markdown prompt. The Field monitor quickstart, meant for developers who want a weekly what-changed brief on a topic in a fast-moving technical field, has this frontmatter:

```yaml
name: Field monitor
description: Scans software blogs for a topic and writes a weekly what-changed brief.
model:
  id: claude-opus-5-6
  effort: low
mcp_servers:
  - name: notion
    type: url
    url: https://mcp.notion.com/mcp
tools:
  - type: agent_toolset_20260401
  - type: mcp_toolset
    mcp_server_name: notion
metadata:
  template: field-monitor
```

*Model.* The `model` key holds an object with two members. `id` selects `claude-opus-5-6`, and its sibling `effort` is set to `low`. Indentation shows the structure: `effort` is a child of `model` and does not stand alongside `name` or `tools`.

*External server.* Notion is connected over MCP (Model Context Protocol). The entry in `mcp_servers` declares a server of `type: url` at `https://mcp.notion.com/mcp` and labels it `notion`.

*Tools.* The `tools` list has two entries, each a toolset. The first is `agent_toolset_20260401`. The second is an `mcp_toolset`, which carries no address of its own; its `mcp_server_name: notion` repeats the label from `mcp_servers` and so points back to the declared server. Notion therefore shows up in two places, once as a server declaration and once as a toolset.

*Identity.* `metadata.template` is set to `field-monitor`. The same string is the quickstart's console key, while the human-readable name is `Field monitor`.